Source material rarely has to be forced into a pitch deck template blindly, since each mismatch has a stated remedy. When a template calls for data the sources do not contain, the gap is flagged for the user or additional sources are searched. When sources hold data that has no place in the template, the question to confirm is whether to leave it out or adjust the template. Data in the wrong format gets transformed. These three gaps and fixes come from the Content Mapping Reference of the pitch-deck skill in Anthropic's anthropics/financial-services repository (Pitch Agent plugin).